The Zoom Meeting SDK gained its raw data features across several releases, and the Zoom plugin's Windows raw video capture guide gives a minimum version for each. Raw recording requires SDK 5.9.0+. Raw streaming started by the host requires 5.11.0+, while raw streaming by a non-host requires 5.12.8+. Requesting local recording permission has the highest requirement of the four, at SDK 5.13.5+.